Developers at a travel-booking firm now finish features much sooner with AI help, yet the release manager sees no change in when customers get them. Anthropic's article "The path to an AI-native SDLC" (December 17, 2026), about the software development lifecycle, describes this pattern. It argues that speeding up one stage isn't enough, because AI-assisted coding gets more work moving and that work backs up at code review and release evidence.

The authors say a team doesn't have to change everything at once. Their method is to find the stage where work waits the longest, fix that stage with one team, and then move to the next one. For the release manager, this means looking at where finished code sits waiting, choosing the longest wait, and working on it with a single team before taking on another.